The client-report skill belongs to the meeting-prep-agent plugin in Anthropic's GitHub repository anthropics/financial-services, where its file sits at `plugins/agent-plugins/meeting-prep-agent/skills/client-report/SKILL.md`. It generates professional, client-facing performance reports that contain portfolio returns, allocation breakdowns and market commentary. The skill's description calls these reports suitable for quarterly or annual distribution.